Why would a newly granted app role seem to have no effect on a running self-hosted Claude Managed Agents server? A role assigned after startup applies only when the server next gets a Microsoft Entra ID token. Any role that the model gateway's app registration requires should therefore go to the server's Azure identity ahead of startup. That identity is configured as it is for Entra ID with Microsoft Foundry. This timing applies to the `azure` credential supplier, which you should test with a turn through the gateway, using your servers' intended identity, before relying on it.